**I'm new to managing our organization through the Claude API, and a request just came back 403 with `api_key_requester_unconfirmed`. What does that mean, and can I just try again?**

You can. Sending the same request again is safe. The Organization error `api_key_requester_unconfirmed`, which uses HTTP status 403, means that the API could not confirm the request came from your organization, and for that reason it refused to make a change to an API key. If retrying doesn't clear it and the error continues, contact Anthropic support and give them the `request_id` from the error response.